**When is the `api_key:` argument actually the right choice?**

*Long-time Rubyist. I habitually pass credentials explicitly to every client I build. Any reason to treat the Claude API gem differently on my dev machine?*

For local development, prefer the bare constructor over a hardcoded key. `Anthropic::Client.new` resolves credentials itself from `ANTHROPIC_API_KEY`, `ANTHROPIC_AUTH_TOKEN`, or a profile created by `ant auth login`. Reserve `api_key:` for when a specific key must be injected:

```ruby
# Default: credentials from the environment
client = Anthropic::Client.new

# Only when a specific key must be injected
client = Anthropic::Client.new(api_key: "your-api-key")
```

One extra requirement applies to a key that isn't scoped to a single workspace. It has to name the workspace, so pass `workspace_id: "wrkspc_..."` on each `create` call.